**Comparison: the two calls to Zoom's token endpoint**

Anthropic's knowledge-work-plugins repository hosts a partner-built Zoom plugin whose zoom-apps-sdk skill shows In-Client OAuth with PKCE, a way to authorize users without leaving the Zoom client that the example rates as the best UX for returning users. Its backend contacts `https://zoom.us/oauth/token` for two purposes: trading an authorization code for tokens, and refreshing those tokens through a helper named `refreshTokens`.

| | Code exchange | `refreshTokens` helper |
|---|---|---|
| `grant_type` | `'authorization_code'` | `'refresh_token'` |
| Other params | `code`, `redirect_uri`, `code_verifier` | `refresh_token` |
| Effect on session | Stores the tokens | Replaces the stored tokens |

Both are POST requests, and both authenticate the app with the same Basic header:

```javascript
'Authorization': 'Basic ' + Buffer.from(
  `${process.env.ZOOM_APP_CLIENT_ID}:${process.env.ZOOM_APP_CLIENT_SECRET}`
).toString('base64')
```

The code exchange needs more inputs. Its `redirect_uri` comes from the `ZOOM_APP_REDIRECT_URI` environment variable, and its `code_verifier` is the PKCE secret kept in the session. On success it saves `access_token`, `refresh_token` and `expires_at`, the last computed as `Date.now() + expires_in * 1000`, with a note that a session, Redis or a database should hold them securely. It then removes the verifier and state and returns `{ success: true }`. A failed exchange produces HTTP 500 with 'Token exchange failed'.

The refresh sends only the grant type and the stored refresh token as params. When Zoom responds, the helper overwrites all three stored values, the refresh token included, with those from the response.